**Stopping a Message Batch before it finishes**

As long as processing has not ended, a Claude API Message Batch (a group of Message creation requests) can be called off. Some work may still finish: requests that are already in progress and cannot be interrupted may be completed by the system before the cancellation becomes final. During that period the batch's state is `canceling`. The beta reference gives the request that starts this as `POST /v1/messages/batches/{message_batch_id}/cancel`.